Four database round trips became one in Claude Code 2.1.274, with the result that a busy Claude apps gateway sees fewer timeouts in its spend-limit check. A second gateway change in that version concerns telemetry: what Claude Desktop and Cowork send through the gateway now includes the subject from the identity provider (IdP), under the name `enduser.sub`.